**A text field with a list under it in a Claude Code mod's pane**

To let users add and delete items in a pane, a Claude Code mod stacks an `Input` over one row `Box` per item and gives every row's `Button` a distinct `key`. After any change, the callback requests a redraw with `$.ui.invalidate('ui.render')` and saves through `$.store.set`. All of this is returned from a JavaScript `ui.render` hook that passes on panes whose `e.requestId` doesn't match. The code below saves notes but doesn't load them in a later session.

```javascript
let notes = []

on('ui.render', { component: 'Pane' }, async ($, e, next) => {
  if (e.requestId !== 'notes') return next(e)
  const { Box, Text, Button, Input } = $.ui.resolve(e)

  const update = async (changed) => {
    notes = changed
    $.ui.invalidate('ui.render')
    await $.store.set('notes', notes)
  }

  const rows = notes.map((note, i) =>
    Box({
      flexDirection: 'row',
      columnGap: 1,
      children: [
        Button({
          key: 'delete-' + i,
          label: 'x',
          plain: true,
          onPress: async () => update(notes.filter((_, j) => j !== i)),
        }),
        Text({ children: [note] }),
      ],
    }),
  )

  const field = Input({
    key: 'new-note',
    label: 'Note',
    value: '',
    onSubmit: async (value) => {
      if (value.trim()) await update([...notes, value.trim()])
    },
  })

  return Box({ flexDirection: 'column', children: [field, ...rows] })
})
```